**Reading `status.removal_started`**

`status.removal_started` tells you how to proceed after the Admin API answers a delete with the 400 error `external_storage_in_use`. That error arises on the first delete of the External Storage (Anthropic's record of a bucket) for a `draining` Amazon S3 bucket in Enterprise Frontier Safeguards (EFS, in beta). Get the External Storage and read the field. A value of `false` sends you to the error's message for instructions. A value of `true` means the removal is irreversible, and you repeat the delete every few minutes until it succeeds.